`vault_id` is the only required argument of the `anthropic_beta_vault` data source in the Anthropic Terraform provider, which is in public beta. Its type is String, and its value is the unique identifier of the vault to retrieve. A vault stores credentials for use by agents during sessions. A block that sets `vault_id` and nothing else satisfies the schema:

```hcl
data "anthropic_beta_vault" "example" {
  vault_id = "<vault identifier>"
}
```